A scheduling product for hair salons reaches its booking system through an MCP (Model Context Protocol) server. Each salon has its own login. The developer has been cloning the Claude agent once per salon so that every copy can carry a different credential.

The MCP connector in Claude Managed Agents splits these two concerns. MCP servers are declared on the agent. Credentials are injected at the session from a vault, the piece of Claude Managed Agents that holds credentials.

For the salon product, the booking server is declared on the agent definition, and the salon's login goes into a vault so that it is supplied at the session. The server declaration and the secret sit in different places, which removes the reason for cloning. Server declaration and vault-based injection are explained at `https://platform.claude.com/docs/en/managed-agents/mcp-connector.md`.